# Worked example: a new repository token on Claude Platform on AWS

A team runs a Managed Agents (beta) session on Claude Platform on AWS, with a GitHub repository attached as a session resource. They have a new GitHub token and want the resource to hold it. The endpoint for this job is Update Session Resource, called at the regional AWS host.

```bash
curl https://aws-external-anthropic.$AWS_REGION.api.aws/v1/sessions/$SESSION_ID/resources/$RESOURCE_ID \
    -H 'Content-Type: application/json' \
    -H 'anthropic-version: 2026-10-21' \
    -H 'anthropic-beta: managed-agents-2026-04-01' \
    --aws-sigv4 "aws:amz:$AWS_REGION:aws-external-anthropic" \
    --user "$AWS_ACCESS_KEY_ID:$AWS_SECRET_ACCESS_KEY" \
    -H "x-amz-security-token: $AWS_SESSION_TOKEN" \
    -H "anthropic-workspace-id: $ANTHROPIC_AWS_WORKSPACE_ID" \
    -d '{
          "authorization_token": "ghp_exampletoken"
        }'
```

The region appears twice, once in the hostname and once in the `--aws-sigv4` signing string. The access key ID and secret access key go to `--user`, joined by a colon. Two further headers carry the AWS session token and the workspace ID.

To handle the result, the team looks at the endpoint's sample 200 response for a repository. It has an `id` like `sesrsc_011CZkZCKr6eXym1gWMPdQiu`, the timestamps `created_at` and `updated_at`, a `mount_path` like `/workspace/example-repo`, a `type` of `github_repository`, the repository `url`, and a `checkout` object like `{"name": "main", "type": "branch"}`. That sample contains no authorization token field.

The endpoint declares three return types: `BetaManagedAgentsGitHubRepositoryResource`, `BetaManagedAgentsFileResource` and `BetaManagedAgentsMemoryStoreResource`. The team's case corresponds to the first one. The other two are listed even though token rotation is currently limited to `github_repository` resources, so the team does not extend the same call to file or memory store resources.